**Design note: where Claude Enterprise connector permissions are enforced**

*Enforcement point.* Custom roles on Claude Enterprise plans carry connector permissions, which set each connector or tool to "Always allow," "Always ask," or "Blocked" for members whose role is "Custom." Anthropic's servers enforce them. Any Claude surface that sends connector traffic through Anthropic is therefore covered.

*Surfaces.* Claude on web and desktop hides blocked connectors, grays out blocked tools and limits the personal approval menu to what the member's ceiling allows. Claude Cowork, in the cloud and on desktop, behaves the same as web. Claude Code rejects blocked tools and shows them as disabled. Claude Mobile on iOS and Android removes blocked tools from what Claude can see and rejects calls to them.

*A display gap on mobile.* Until interface updates ship, the connector settings in Claude Mobile may present a blocked tool as active. The appearance is misleading, because the tool cannot be used. Administrators should not read that screen as evidence that a block failed.

*Failure behavior.* If the permissions cannot load for a short time, the member sees a banner stating that connectors couldn't load, along with a retry. The system fails toward denial and never toward granting, so an outage of this kind cannot let a blocked tool reach the connected service.

*Boundaries.* The permissions reach only connectors that the organization has added under Organization settings > Connectors. Two cases fall outside them. A connector that a member runs locally on their own machine is not governed. Claude Cowork deployed on a third-party platform is not governed either, and such deployments should be controlled with MDM instead.